**Q: Inline base64 image in `anthropic_beta_deployments` results: which fields?**

There are two, both read-only strings. In the Anthropic Terraform provider's `anthropic_beta_deployments` data source, they sit under `items.initial_events.user_message.content.image.source.base64`, the path for an image embedded in a deployment's initial user message:

- `data` holds the Base64-encoded image data.
- `media_type` holds the MIME type of the image. The schema gives "image/png", "image/jpeg", "image/gif" and "image/webp" as examples.

To learn the format of an embedded image, read `media_type`. To get the encoded image itself, read `data`. The `base64` attribute is one of three under the image's `source`, alongside `file` and `url`.